**Checkpoint freshness in transparency log verification**

A checkpoint of the beta Access Transparency transparency log is a signed statement that includes the log's tree size and root hash. Never cache it. Each time a verifier needs the current state, it calls the Compliance API's `GET /v1/compliance/transparency_log/checkpoint` again. A cached copy reports the size the log had earlier, so Access Transparency events served since then seem to fall outside the log's coverage. This rule concerns the latest checkpoint; durably saving the last checkpoint you verified, as the starting point for a later consistency proof, is a separate and expected step.